**Q: A colleague says that if we have only one approved supplier for a part, the `supplier-quote-request` skill treats that as a bigger deal than the package itself. True? And what comes after?**

Your colleague has it about right. Step 8 of this skill in Anthropic's Claude for Manufacturing plugin tells Claude: "If exactly one approved supplier exists, flag it loudly — that is the finding." The skill adds that this is usually more urgent than the package it appeared in.

Once candidate suppliers are identified, the buyer releases the package. Steps 9 to 13 follow, covering email drafts, response tracking, reading bids, comparison and a recommendation, and they often run across several conversations.